Node 18+ on a macOS or Linux machine is the whole prerequisite for one infrastructure-as-code plugin in the Claude marketplace. Its listing says nothing more is needed, since the first start downloads the tool and the engine comes up on demand. The included component is marked "Runs on your computer." These are the stated requirements of Turf, which is used from Claude Code.